Three source structs work with `anthropic.NewDocumentBlock`, the Anthropic Go SDK helper for giving the Claude API a document. `Base64PDFSourceParam` takes a base64-encoded PDF in `Data`. `URLPDFSourceParam` points to a PDF through its `URL` field. `PlainTextSourceParam` takes a plain-text document, also in a field called `Data`. All three go through the same helper call.

```go
anthropic.NewDocumentBlock(anthropic.Base64PDFSourceParam{Data: b64})
anthropic.NewDocumentBlock(anthropic.URLPDFSourceParam{URL: "https://..."})
anthropic.NewDocumentBlock(anthropic.PlainTextSourceParam{Data: "..."})
```